Sticky routing, a part of the Claude API's server-side fallback beta, can send a turn straight to the fallback model. When that happens, no model declined the request, so the response carries no `fallback` block even though the fallback model wrote the answer. The way to identify such a turn is its `fallback_message` entry.